To have Claude Code review a pull request, create an issue for a bug, or show the open PRs assigned to you, it needs a connection to GitHub and a credential for the relevant repositories. The credential is a fine-grained GitHub personal access token sent in an `Authorization` header, and the connection is GitHub's remote MCP server at `https://api.githubcopilot.com/mcp/`. Substitute your token for the placeholder, since a placeholder is saved but fails to connect later:

```bash
claude mcp add --transport http github https://api.githubcopilot.com/mcp/ --header "Authorization: Bearer YOUR_GITHUB_PAT"
```